# Reviewer Briefing: Workflows That Use the Claude Code Base Action

This briefing is for anyone reviewing a GitHub Actions workflow that contains `anthropics/claude-code-base-action@beta`, the Claude Code Base Action. Four points are worth reading closely.

**Who is responsible for trust.** The action installs Claude Code and runs it with whatever inputs the workflow supplies. As a thin wrapper, it enforces no trust boundaries of its own. Its README puts the duty on the caller, in bold: "The caller is responsible for ensuring the working directory and prompt are trusted." A reviewer should therefore trace where the prompt comes from and what the working directory holds.

**Permissions for federation.** A workflow may use Workload Identity Federation instead of a static API key or OAuth token. In that arrangement the action fetches the workflow's GitHub OIDC (OpenID Connect) token, which the Claude Code CLI exchanges for a short-lived access token. The job must carry the `id-token: write` permission:

```yaml
permissions:
  contents: read
  id-token: write
```

**Environment variables.** Custom variables are found in the `settings` input, written as JSON under an `"env"` object. The README's staging example shows the shape:

```yaml
settings: |
  {
    "env": {
      "ENVIRONMENT": "staging",
      "API_URL": "https://api-staging.example.com",
      "DEBUG": "true"
    }
  }
```

**Turn limits.** The number of conversation turns can be limited with `--max-turns`, placed among the Claude CLI flags in the `claude_args` input. A line reading `--max-turns 5` limits the conversation to five turns:

```yaml
claude_args: |
  --allowedTools "Bash(git:*),Read,Glob,Grep"
  --max-turns 5
```